**`client.beta.organization.users.list()` and automatic paging**

In the Anthropic Python SDK (`anthropic>=1.1.0`), `client.beta.organization.users.list(limit=100)` lists the members of a Claude Console organization through the Admin API. Looping over the result does not stop after the first page: iteration fetches every page automatically, as it does for other Admin API list calls. When only the first few members are needed, wrap the call in `itertools.islice`. Here `client` is an `anthropic.Anthropic` client holding an admin credential.

```python
from itertools import islice

for user in islice(client.beta.organization.users.list(limit=100), 10):
    print(f"{user.email:<45} {user.role:<16} joined {user.added_at:%Y-%m-%d}")
```